A school district's help desk keeps hearing from the pilot group, who moved Claude Desktop to the Enterprise Admin Console early, that some of their earlier work never showed up. Their laptops migrated before Claude Desktop 5.11492.0, and earlier releases migrate fewer items.

An update can bring some of the missing items, though not necessarily all. A device gets them the first time it starts the release that covers those items, or a later release, and only while the **Automatically import earlier third-party sessions** switch is on. The switch is in **Organization settings > Desktop 3P > Capabilities**, under **Claude.ai data import**, and the change needs **Save changes**.

The administrator should expect a side effect: turning the switch on also migrates the devices that haven't migrated yet, each one the next time the app starts.